**Our organization runs Claude with the HIPAA-ready configuration. What has to happen before we can bring our Claude Design projects over, and does our agreement cover them afterward?**

An Owner has to turn on two settings, Artifacts and Design. According to Anthropic's December 1, 2026 changelog entry, organizations with the HIPAA-ready configuration can move Claude Design projects into Claude once both are on. Your agreement does not cover what you move: moved projects and design systems aren't covered under your business associate agreement (BAA). Anthropic therefore says to keep protected health information (PHI) out of them. The standalone site at claude.ai/design closes on December 14, 2026.